Async tools in Claude Managed Agents let an agent continue while its tool calls are open, and they are a good default for new sessions and deployments. They also narrow what an approval does. With async tools on, a call that awaits approval holds only itself, and the agent can go on with other work. Leave them off when all work must stop while a person decides.